**Q: For Claude Opus 4.5 I planned on `budget_tokens` of 500 for quick jobs, and equal to `max_tokens` for big ones. Are both fine?**

Neither fits the rules. Extended thinking, the deprecated fixed-budget mode on the Claude Messages API, is turned on by setting `thinking` to `{"type": "enabled"}` along with `budget_tokens`. That budget has a floor of 1,024 tokens, which rules out 500. It must also be less than `max_tokens` so that the answer has room, which rules out making them equal. A valid pair of Python SDK arguments for a quick job looks like this:

```python
max_tokens=4000,
thinking={"type": "enabled", "budget_tokens": 1024},
```

Claude 4.7 and later models reject this setting with a 400 error.